An IT administrator is setting up tools for the legal team and gets two questions. One lawyer asks what happens to owner alerts while chat is not yet connected. An engineer who owns a policy asks whether he will be pinged every day about the same item.

The gap-surfacer skill in the regulatory-legal plugin of Anthropic's claude-for-legal repository answers both. It reaches Slack through the Slack MCP, the connection that lets Claude send messages there. If the Slack MCP is not configured, the skill does not send Slack notifications. It falls back to flagging in the status report, noting that the owner notification was not sent and needs manual follow-up.

For the engineer, the limit is one reminder per 7-day period per gap, a gap being one tracked policy shortfall. The skill's wording is "Nag once, not constantly." Reminder timestamps are recorded in the tracker to avoid repeats.